**Q: I'm off on vacation soon. I believe the GoHighLevel appointment plugin for Claude can close those days, and also undo it if my plans change. True?**

That is true on both counts. The Appointment Booking for GoHighLevel plugin from MakeBox includes a skill called `block-time-off`, which blocks hours or days in a GoHighLevel calendar so nobody can book them. The same skill can change an existing block or remove it. All three actions, blocking, changing and removing, happen after approval. Its description says to use it when someone asks to block, close or take off time, says "I am away", or mentions a vacation or a holiday.